**Questions and answers: why some attacks on AI agents go unnoticed**

Several threats described in Anthropic's guide "Zero Trust for AI Agents" slip past users, access controls or monitoring. These answers explain how.

*Why doesn't the user notice an indirect prompt injection?*
The malicious instructions are embedded in external data that the agent processes, such as web pages or emails, so the user never sees the payload. The agent executes it as though it were a legitimate request. The guide regards this as the more insidious form of prompt injection, and it cites Microsoft Research as confirming that LLMs cannot reliably tell informational context apart from actionable instructions.

*Why don't access controls stop tool misuse?*
An agent can be manipulated into using its tools maliciously while staying within its authorized privileges. Since the agent is operating within its granted permissions, the guide says, traditional access controls can't prevent the attack.

*Why does host-centric monitoring miss tool chaining?*
A tool chaining attack tricks an agent into combining legitimate tools in a harmful sequence. The guide's example chains a secure internal CRM tool with an external email tool to exfiltrate customer data that neither would expose alone. Each command runs through trusted binaries under valid credentials, so the monitoring finds no malware and the misuse goes undetected.

*Why is long-term memory drift hard to detect?*
Drift happens when summaries or peer-agent feedback gradually shift an agent's stored knowledge or goal weighting. The agent's behavior deviates over time, but no single change appears malicious.